**What developers can do with a session thread**

Session threads are how a multiagent session in Claude Managed Agents (beta) keeps its agents' activity apart: each agent works in a thread, and that thread has an event stream of its own. Five operations are open to developers:

- listing the threads in a session
- reading a thread's events
- interrupting a thread
- archiving a thread
- handling tool permissions across threads

A subagent's thread stays available until you archive it, so the agent that delegated the task can send it follow-up messages.